Three thousand course syllabi need the same treatment at a university: pull out the reading list, check each title against a catalog file, and flag gaps. The developer has sketched a script on the Messages API that makes several Claude calls per syllabus, and asks whether anything else on Claude Platform fits.

The Messages API can run this job. Claude Managed Agents is another way to build it, because the work is large and repeats one step across many items. Had the goal been an agent, Managed Agents would be the default choice rather than an alternative.

Three conditions deserve checking before switching. Managed Agents is in beta. It is not offered on every platform, so availability on the university's platform comes first. Its inputs must also be supplied as uploaded files or a mounted GitHub repository, which applies to the syllabi and the catalog.